How low can you move a session's spend cap once the agent has started working? In Claude Managed Agents (beta `managed-agents-2026-04-01`), the answer depends on how much list cost the session has consumed, because any new cap must be above that number. If $12.00 is already used, a cap of `"1200"` cents does not exceed it, while `"1300"` does. The previous cap is not the lower bound, so decreases are valid, and so are increases. Either change is made by sending a `budget` with a different `max_list_cost` to `POST /v1/sessions/$SESSION_ID`.